Rafael's startup has an invented name, and Claude Code underlines it in every prompt he types. He has searched the settings for an ignore list and found none.

Claude Code keeps no word list of its own. Its spell checking in the prompt input hands the decision to the installed checker, which is aspell, hunspell, or ispell, and a word is misspelled when that program says so.

The remedy therefore lives in the checker. Rafael adds the company name to that checker's personal dictionary, following the checker's own documentation. It has to be the program Claude Code is running: the one named in the `checker` field of `spellcheck`, or otherwise the first found among aspell, hunspell, and ispell.

He then restarts Claude Code, since it picks up the new word after a restart.